When a team wants its email deliverability audited, including its SPF, DKIM and DMARC setup, a plugin on the Claude marketplace offers that check. The publisher is Poptin, and the listing's title is Email Marketing Skills - Automations.app. The deliverability audit is one of the jobs covered by its 21 email marketing skills.